**Decision guide: egress for cloning, pushing, and building in Claude Code self-hosted environments**

Self-hosted environments, in public beta on Team and Enterprise plans, run Claude Code cloud sessions on runners in your network. Answer these questions to choose the source-control and dependency hosts to allow. The guide assumes no self-hosted Agent Proxy; behind one, the narrower runner egress rule applies.

**Which git hosts do the runner's sessions use?**
Allow each of them on port 443 or 22 for cloning and pushing, whether it is `github.com` or your GitHub Enterprise host.

**Does the runner use `--use-anthropic-git-proxy`?**
With this flag, `github.com` git traffic travels through `api.anthropic.com`, so the direct path to `github.com` is unnecessary. Keep the direct path in two cases: you set `--push-outcome-on-release`, or a `post-session` hook pushes.

**Does the image include the GitHub CLI, and do sessions receive a github.com credential such as a `GH_TOKEN`?**
When both are true, allow `api.github.com` on port 443. The git proxy flag makes no difference to this answer, because the host is needed with or without it.

**Do sessions install plugins or start MCP servers with `npx`?**
Allow `registry.npmjs.org` on port 443. A plugin install uses it to fetch npm-source plugin packages and to install a plugin's Node.js dependencies, and an `npx`-launched MCP server uses it when it runs.

**Do sessions install dependencies to build or test your repositories?**
Give them either an internal mirror of the package registries your builds use or the registries themselves, on port 443 or the mirror's port.

For example, a runner with the git proxy flag, a pushing `post-session` hook, and no GitHub CLI still needs `github.com` but not `api.github.com`.